`/launch-website` is a planning command in the SearchAtlas Toolkit plugin on the Claude marketplace. It plans a complete new-site launch that covers site architecture, per-page SEO briefs and tracking setup. The briefs include keywords, metadata, schemas and FAQs. According to the plugin's listing, the plan is grounded in live SearchAtlas MCP (Model Context Protocol) data.